**Q: The Connect a gateway dialog in Claude Tag shows a "Control subject". What is it, and should my gateway reject it?**

Don't reject it, and don't grant it anything. When the console runs its connection check for a gateway in Federated agent access, it presents an identity token for a reserved test agent in your organization. The **Control subject** in the **Connect a gateway** dialog is that test agent's subject, the value of the token's `sub` claim. Your gateway has two obligations toward it. It must answer that token with a 2xx status so that the check can pass, and it must grant that subject no access.